**Q: If I run `/stakeholder-update` from Anthropic's product-management plugin for my execs, I should expect something short, and something longer for engineers. Correct?**

Correct. The stakeholder-update skill tells Claude that executive updates should be under 300 words and framed in terms of outcomes and goals, not activities and tasks. Engineering updates can be longer, though they should still be structured for skimming. For every audience the instruction is to keep updates scannable, with bold for key points and bullets for lists. The skill sums up the idea as matching length to the audience's attention: executives get a few bullets, and engineering gets the details it needs.